For a Claude Enterprise organization, the `roles[]` query parameter of the Claude API's List Invites endpoint (`GET /v1/organizations/invites`) accepts `user`, `owner`, `primary_owner`, `membership_admin` and `managed`. The parameter limits the results to invites whose `role` equals one of the supplied values. Accepted values depend on the organization type, and Console and API organizations use a separate list that shares only `user` with this one.